**Q: How can I verify that our old US-only opt-out for Claude survived the move to the new data residency controls? What values should I be looking for?**

Check the workspace for this pair of settings, the new equivalent of the legacy global routing opt-out:

- `allowed_inference_geos: ["us"]`, which limits the workspace to US inference
- `default_inference_geo: "us"`, which is used when a request omits `inference_geo`

In the Claude Console they appear on the Data residency page (`platform.claude.com/data-controls/residency`) under **Inference geo**, as **Allowed** and **Default**.

Organizations that had opted out got both values automatically. Every API request made with the workspace's keys continues to run on US-based infrastructure, with no code change or other action on your part.